After a painful cleanup, the maintainer of a sales-research agent worries that a colleague will someday add a reminder that is injected on one turn and stripped on the next. On the Claude API with Claude Sonnet 5.5, such an edit invalidates earlier reasoning, and code review alone might miss it.

Preserved thinking can act as the regression test. It checks each replayed `thinking` block against the system prompt, tools and messages that preceded it, and setting `prefix_mismatch_behavior` to `"error"` makes a mismatch fail the request. That value belongs in CI. The maintainer keeps one multi-turn captured conversation per traffic class, for example one for chat sessions and one for scheduled research runs, and replays each with `"error"` set. A newly introduced edit to earlier content then fails the build before it reaches users.